Before approving Claude Code for a robotics company, Anneke, a systems administrator, drafted four requirements: block certain commands, isolate execution, route API traffic through the chosen provider, and limit sign-in to the company's organization. A colleague suggested writing them as instructions for Claude to read.

These belong in Claude Code's managed settings, which the client enforces regardless of Claude's decisions. Each requirement maps to a key:

| Requirement | Managed setting |
| :- | :- |
| Block particular tools, commands or file paths | `permissions.deny` |
| Require sandbox isolation | `sandbox.enabled` |
| Set environment variables and API provider routing | `env` |
| Restrict login method and organization | `forceLoginMethod`, `forceLoginOrgUUID` |

Writing them in a managed CLAUDE.md, the organization-wide instruction file, would only guide Claude's behavior, since that file isn't a hard enforcement layer.